**Schema-valid results from Claude Fable 5.2 without forcing a tool**

Code written for Claude Fable 5 may force a tool call either to run that tool or just to receive JSON matching a schema. Claude Fable 5.2 rejects forcing, so choose by purpose. When only valid JSON was wanted, switch to JSON outputs. When the call itself matters, name the tool in an instruction, mark it `strict: true`, and use:

```text
tool_choice: {type: "auto"}
```

An organization with customer-managed encryption keys has access to neither JSON outputs nor strict tools on Claude Fable 5.2. There, the instruction and `auto` stay, and the application checks each tool input itself.